# Anatomy of an Agent File: The Deployment Orchestrator in `enterprise-devops`

The plugin-structure skill, part of the plugin-dev plugin in Anthropic's claude-plugins-official repository, illustrates Claude Code plugin layout with complete sample plugins. The advanced sample, `enterprise-devops`, contains an agent file at `agents/orchestration/deployment-orchestrator.md`. It defines a specialized agent for orchestrating complex deployments across multiple environments.

The file opens with YAML frontmatter, the block of metadata between `---` lines at the top of a Markdown file. This frontmatter holds two fields, `description` and `capabilities`:

```markdown
---
description: Orchestrates complex multi-environment deployments with rollback capabilities and health monitoring
capabilities:
  - Plan and execute multi-stage deployments
  - Coordinate service dependencies
  - Monitor deployment health
  - Execute automated rollbacks
  - Manage deployment approvals
---
```

After the frontmatter comes a Markdown body that covers the agent's expertise, its orchestration process and its integrations.

The five capabilities are short statements of what the agent does. The Expertise part of the body also has five entries, and each gives specifics. Deployment strategies are blue-green, canary and rolling updates. Dependency management means service startup ordering and dependency injection. Health monitoring consists of service health checks and metric validation. Rollback automation is automatic rollback on failure detection, and approval workflows are multi-stage approval processes.

Read side by side, the two lists follow the same order of topics: deployment, dependencies, health, rollback and approvals. The capability "Coordinate service dependencies", for example, sits in the same position as the expertise entry on startup ordering and dependency injection.